**Q: Our team is particular about privilege markings. How does the claude-for-legal litigation plugin learn our way of doing it, and does it get used afterward?**

The litigation-legal plugin's setup skill, `/cold-start-interview`, captures an in-house team's privilege conventions in its House style pillar. Three things are recorded. The first is marking. The second is the default posture on subjective privilege calls, which the skill gives as mark and flag. The third is the review mechanic, which can be inline, a queue, or both. These answers feed the `/privilege-log-review` skill, which applies your marking rules and review mechanic on every privilege-log pass. According to the plugin's README in Anthropic's repository, every output remains a draft for attorney review.